Travelers who want to find and book things to do from within Claude can use an app that searches a catalog of tours, attractions and experiences in natural language. That app is Viator, and the catalog it searches is Viator's own. It appears in the Claude marketplace on claude.com under the tagline "Book travel experiences around the world".